A test engineer runs his company's meeting bot from a field office with an unreliable connection. He would like the log to show what picture size and speed suit the link at that moment.

The Zoom Meeting SDK for Windows supplies that hint. In the virtual camera interface `IZoomSDKVideoSource`, the `onPropertyChange` callback carries the resolution and frame rate that the SDK suggests based on the network. They arrive in a `VideoSourceCapability` named `suggest_cap`, with `width` and `height` for resolution and `frame` for frames per second. The send-raw-data example in the Zoom plugin for Claude (anthropics/knowledge-work-plugins) prints all three:

```cpp
void onPropertyChange(IList<VideoSourceCapability>* support_cap_list,
                      VideoSourceCapability suggest_cap) override {
    std::cout << "Suggested: " << suggest_cap.width << "x"
              << suggest_cap.height << " @ " << suggest_cap.frame << "fps" << std::endl;
}
```

The example only logs the suggestion.